**Supplying credentials to a Rivet Team Chat app**

Credentials for the Zoom plugin's minimal Rivet app (in Anthropic's knowledge-work-plugins repository) are passed in through the environment. Three variables carry them: `RIVET_CLIENT_ID`, `RIVET_CLIENT_SECRET` and `RIVET_WEBHOOK_SECRET_TOKEN`. They feed the options `clientId`, `clientSecret` and `webhooksSecretToken` in that order. Note that the option name spells "webhooks" in the plural while the variable uses the singular "WEBHOOK". Together with `installerOptions` and `port`, these make up the five options given to the `TeamChatClient` constructor.

```javascript
new TeamChatClient({
  clientId: process.env.RIVET_CLIENT_ID,
  clientSecret: process.env.RIVET_CLIENT_SECRET,
  webhooksSecretToken: process.env.RIVET_WEBHOOK_SECRET_TOKEN,
  installerOptions: {
    redirectUri: process.env.RIVET_REDIRECT_URI,
    stateStore: process.env.RIVET_STATE_STORE_SECRET,
  },
  port: Number(process.env.RIVET_PORT || 8080),
});
```